Why would a sync of Claude Managed Agents files print a plan and then create nothing? One cause is a missing terminal. In a coding agent's shell, the `ant` CLI shows the plan and exits, and it applies only when given a flag representing the user's approval. That flag, `--yes`, is added once the user has seen the dry-run plan and said to go ahead. The other cause is the preview mode, which lists every field and never changes anything:

```sh
ant apply --dry-run -v agents/<name>.md environments/<name>.yaml
```

In a terminal, `ant apply agents/<name>.md environments/<name>.yaml` asks, then creates, and a rerun after edits updates the resources.